`BetaManagedAgentsTextBlockType.Text` is an example of the single-member enums that v13 of the Claude API C# SDK (API version `2026-10-21`) removes from `required` properties. Nearly all such properties are the `Type` of a class under `Anthropic.Models.Beta`: `Agents`, `DeploymentRuns`, `Deployments`, `Dreams`, `Environments`, `MemoryStores`, `Sessions`, `UserProfiles`, and `Vaults`. In v13 each is a `JsonElement` that the constructor fills in, so delete the assignment:

```csharp
// v12
new BetaManagedAgentsTextBlock
{
    Type = BetaManagedAgentsTextBlockType.Text,
    Text = "Hello Claude!",
};

// v13
new BetaManagedAgentsTextBlock { Text = "Hello Claude!" };
```